**Seeing new artifact folders and where they were made**

When someone creates a folder to hold artifacts, the Claude Compliance API records which folder it is and which folder directly contains it. The record is a `claude_artifact_folder_created` activity in the output of `GET /v1/compliance/activities`. For a folder made inside another one, it includes these fields:

```json
"type": "claude_artifact_folder_created",
"claude_artifact_folder_id": "cfld_...",
"parent_claude_artifact_folder_id": "cfld_..."
```

The first tagged ID belongs to the new folder and the second to its direct parent. A folder made outside any other folder has no `parent_claude_artifact_folder_id` in its activity.